Saved progress lets an unfinished prior authorization review be picked up again. Two waypoint files record it: `waypoints/assessment.json` holds the consolidated result of Subskill 1, Intake & Assessment, and `waypoints/decision.json` holds the final decision from Subskill 2, Decision & Notification. Both belong to `prior-auth-review-skill` in Anthropic's GitHub repository anthropics/healthcare. On invocation, that skill first looks for an incomplete request and auto-resumes it if there is one. It then gathers request details, executes the two subskills in order and delivers the authorization decision package.